A customer-managed encryption key (CMEK) affects how the Claude Tag API (beta, Claude Enterprise only) handles Bundle requests. If your organization uses one, any request for the repositories, plugins, credentials, or domain entries of a Claude Tag Bundle can return `403` with no error code. That includes reads. Ask your Anthropic account team which restrictions on Bundle changes apply to you.